# Decision guide: does your proxy need setup for Claude Desktop on 3P?

Most networks with a corporate HTTP proxy need no changes for Claude Desktop on 3P. Work through these questions to find out whether yours is an exception.

**Should the product use a proxy that differs from the one in the OS settings?** Pin one from managed configuration with the `egressProxyUrl` or `egressProxyPacUrl` key. Pinning requires Claude Desktop 1.44121.1 or later; earlier releases ignore both keys.

**Does the proxy inspect TLS traffic?** Have devices trust its certificate.

**Does the proxy ask for a username and password?** Requests will fail, because nothing can show that prompt: not the app window, not the agent (the Claude Code engine that runs sessions), and not the server of the built-in GitHub connector. Run a forwarding proxy on the device, such as Cntlm or Px, that authenticates to the corporate proxy. Then point the OS proxy settings or `egressProxyUrl` at it.

**Is the proxy on Windows set by a policy for the whole PC?** Pin it. The sandboxed shell, the isolated environment where task commands like `pip` and `npm` execute, follows only the user's own proxy settings on Windows.

**Do Macs fetch a PAC (proxy auto-configuration) script from a plain `http://` address?** Move the script to `https://`. macOS refuses to download the sandboxed shell's copy from an address like `http://pac.example.com/proxy.pac`, so the shell goes without the script even though the app and the agent are still proxied as it directs. Plain `http://` is accepted only for these hosts:

- a name with no dot in it
- a `.local` name
- a loopback address
- a private-network IPv4 address such as `10.0.0.5`